**Customer use** is the answer to select in Anthropic's Verification Portal when an AWS account or Google Cloud project being linked serves a platform's end customers. The portal might ask what the account or project is used for when the person who started the link returns to complete verification. Such links let Anthropic match user profile IDs on Claude requests to end customers. Changing the answer afterward might require Anthropic support.